The Claude Enterprise IP allowlist (beta) blocks access to one organization and leaves a person's other accounts alone. A blocked user can still sign in and work in other organizations or in a personal account. For remote users, the list means that phones on mobile data, home Wi-Fi, and laptops off the VPN are blocked until they connect through a network that is on the list.